A systems administrator at a multinational manufacturer manages Slack through an Enterprise Grid. Some workspaces were connected to Claude Tag individually, while others came in through the Grid, and she wonders whether her reporting tool needs two data models.

One is enough. Get Slack Workspace, the beta Claude API endpoint at `GET /v1/organizations/claude_tag/slack_workspaces/{id}`, returns a `BetaClaudeTagSlackWorkspace` object. That object represents a Slack workspace the organization has connected, either the workspace itself or through its Slack Enterprise Grid, so both kinds share the same type.

What the object carries depends on the request. By default it holds the settings the workspace stores. With the query parameter `include_inherited` set to `true`, it holds the settings that apply in the workspace, with the organization's Slack defaults taken into account.